Having a draft Business Requirements Document ready before a project's kickoff meeting is now the norm for HubSpot's Business Systems team, says Jon Blackwell, its manager. The draft does not stay fixed: the team feeds meeting transcripts and other new inputs into the working session, and the document changes along with the project. Blackwell told Anthropic that this rests on document-formatting skills tailored to the team's way of working, which the team developed using Claude Cowork.